Moving a refused Claude request to a model without fast mode means dropping the fast setting before redeeming the fallback credit token (beta); a request that never had it can't gain it on the retry. Effort is more flexible on Microsoft Foundry, the Claude API and Claude Platform on AWS, where it can be set, altered or deleted, except for tokens from a message thread and for retries that also have to omit `output_config.task_budget` or `thinking`. The fields involved are `speed: "fast"` and the top-level `output_config.effort`.